**Picking a Zoom caption feature, and who may switch it on**

Host privileges are required for most operations that enable or disable captioning, according to the Zoom plugin's Windows Meeting SDK captions guide (anthropics/knowledge-work-plugins). A developer also has to decide which kind of text the app needs, since the guide treats the two kinds as separate features and advises enabling the one that is wanted. Text typed by a person the host assigns is called manual closed captions, and automatic speech-to-text with optional translation is called live transcription.